A treasury analyst has been asked to test the controls around cash and wants to know what word to type for her area, and what to do when only one control needs attention.

She is using the sox-testing skill from Anthropic's Finance & Accounting plugin (anthropics/knowledge-work-plugins), called as `/sox <control-area> <period>`. The control-area argument accepts `revenue-recognition` (order-to-cash), `procure-to-pay` or `p2p` (procurement and AP), `payroll`, `financial-close` (period-end close and reporting), `treasury` (cash management), `fixed-assets`, `inventory`, `itgc` (IT general controls: access, change management, operations), `entity-level` (entity-level and monitoring controls) and `journal-entries`. It also takes any specific control ID or name.

Cash management belongs to `treasury`, so she types:

```
/sox treasury 2024-H2
```

For the single control, she puts its ID or name in place of `treasury`. The skill does not provide audit or legal advice.